A team that connects its own authorization service to a self-hosted Claude Managed Agents deployment has rules to write when it adopts the preview Files API. The service must cover file operations, which have action names that start with the `file:` prefix. Two examples of those names are `file:get` and `file:attach`.